Marcus, who administers developer tooling at a game studio, tried to measure how often engineers turn down actions that Claude Code proposes. He searched the records of finished tool runs for refusals and found none, though he had declined an edit himself that morning.

He was reading the wrong event. Claude Code logs the OpenTelemetry event `claude_code.tool_result` when a tool completes execution. A rejected tool call never runs, so no such event is emitted for it. This is why its `decision_type` attribute is always `"accept"`.

Rejections are covered by the tool decision event, `tool_decision`, and Marcus should query that for his refusal numbers. `claude_code.tool_result` remains the right event for calls that ran, where `success` is `"true"` or `"false"` and `duration_ms` gives the execution time in milliseconds.